**What exactly does Anthropic collect if I do one of its surveys or interviews? Only my answers?**

More than your answers. When you participate in an Anthropic research study, survey, or interview (Anthropic Interviewer, for example), Anthropic collects four things:

- the responses you give
- any survey or study metadata associated with them
- associated account data
- metadata about your participation, such as timestamps and session identifiers

The Supplemental Anthropic Interviewer Privacy Policy groups all four under one name, "Study Participation Data". Whenever that policy describes how Study Participation Data is used or shared, it means this whole set, including the account data and the session metadata.